# Glossary of `ant` CLI input and output terms

`ant` is the command-line tool for the Claude API. The entries below define syntax that appears in its commands.

**Bare path.** A file path with no prefix, used by flags that take a path. `ant files upload --file ./report.pdf` is an example. It differs from a quoted `@` path, which copies a file's contents into a field of the request body.

**`@file://` and `@data://`.** Prefixes that set the encoding of an `@` file reference: plain text for the first, base64 for the second. Without them, the CLI detects the file type and base64-encodes binary files automatically.

**Escaped `@`.** The way to send a string like `@username` literally in a stdin document or a structured flag value such as `--message`. Inside double quotes in YAML or JSON, it is `"\\@username"`. In single-quoted or unquoted YAML, it is `\@username`. Shell quoting plays no part in the choice.

**`--raw-output` (`-r`).** An option that prints string results without their JSON quotes, comparable to `jq -r`.

**`--format raw`.** An output format that emits the response body's raw JSON bytes and skips auto-pagination. On list endpoints, a `--transform` expression (a GJSON path that filters or reshapes the response) then applies to the pagination envelope rather than to each item.

**`ANTHROPIC_CUSTOM_HEADERS`.** An environment variable holding HTTP headers for the CLI to add to its API requests, one `Name: value` pair per line. Use it with the latest version of `ant`. It has no effect on Claude Models on Google Cloud (Anthropic managed), where custom headers are unavailable.

```bash
ANTHROPIC_CUSTOM_HEADERS="X-Team: docs
X-Environment: staging" ant models list
```